Organizations that have enabled customer-managed encryption keys, zero data retention, or HIPAA go without two of Claude's sign-in aids for browsing, and they aren't necessarily the only organizations affected. In them, Claude can't present the form meant to keep passwords out of the conversation, and it can't look up a one-time code in a user's connected apps. The two missing features are the secure sign-in form and the finding of sign-in codes.